**Hunting for an endpoint under `/v1/sessions` that returns the files my agent generated. Am I looking in the wrong place?**

Yes, that listing belongs to the Files API. To see the files of one Claude Managed Agents session, call `GET /v1/files` with `scope_id` set to the session ID. The filter requires the `managed-agents-2026-04-01` beta header, which you pass explicitly:

```python
files = client.beta.files.list(
    scope_id="sesn_abc123",
    betas=["managed-agents-2026-04-01"],
)
```

That example is Python, and TypeScript and Ruby share the name `client.beta.files.list()`. In Go and C# the method is `client.Beta.Files.List()`, in Java and Rust `client.beta().files().list()`, and in PHP `$client->beta->files->list()`. From the CLI, run `ant beta:files list`.